A community foundation trustee is drafting a discussion paper for her board. She can't decide whether AI belongs under back-office efficiency or under the programs that the foundation funds.

The Patrick J. McGovern Foundation (PJMF) places it under both. Anthropic's case study says PJMF positions AI as an operational enabler and as a programmatic lever. The operational side covers tools like Grant Guardian, which uses Claude to standardize financial review of grant applicants. The programmatic side concerns helping grantees use AI in their mission-driven work: PJMF trains other funders to evaluate proposals that incorporate AI, and its Learning Hub offers nonprofits workshops and other materials.

According to the case study, PJMF is working through this dual role toward a future where all philanthropic organizations, regardless of size or resources, can make more informed decisions and support innovative solutions to the world's most pressing challenges.